To get a skill you made in Claude into a colleague's hands, you need a Team or Enterprise plan and the colleague's name or email. Reaching an existing group in your organization is possible only on Enterprise, and only with the "Share with groups" toggle on. In both cases, open Customize > Skills, find your skill, and click the three-dot menu (...) beside it. Pick "Share," choose the people or the group, and confirm by clicking "Share."